A wedding-planning app shows each couple a badge for their Claude-powered planning conversation. The developer coded only two values, "working" and "over", and flips the badge to "over" whenever nothing has happened for ten minutes. Couples who return the next day find their conversation marked finished, and the app has no logic for picking it back up.

The conversations run as sessions on Claude Managed Agents, and a session has its own lifecycle with status transitions. Idle and terminated are both among its states, each with its own meaning, and there are rules for resuming. The fix is to drive the badge from the session's status instead of a timer, to handle idle and terminated as separate cases, and to follow the resume rules when a couple comes back. The Sessions documentation under `https://platform.claude.com/docs/en/managed-agents/` on platform.claude.com sets out the transitions and those rules.